Cleaning up a Zoom Contact Center integration in an Android app involves two calls, `logoff` and `releaseZoomCCService`. They close a sequence that opens with initializing in `Application.onCreate`, continues by passing a `ZoomCCItem` to the service's `init`, and shows the channel through `fetchUI`. This ordering is the Android Native pattern confirmed by the contact-center samples validation in the partner-built Zoom plugin for Claude.